# Troubleshooting: 403 Forbidden When Listing Organization Users in the Claude Compliance API

**Symptom.** A request to the Compliance API's List organization users endpoint, `GET /v1/compliance/organizations/{org_uuid}/users`, fails with 403 Forbidden:

```bash
curl --fail-with-body -sS -G \
  "https://api.anthropic.com/v1/compliance/organizations/91012d09-e48b-438e-a489-1bebfd8fa6f9/users" \
  -H "x-api-key: $ANTHROPIC_COMPLIANCE_ACCESS_KEY" \
  -H "anthropic-version: 2026-10-21" \
  --data-urlencode "limit=500"
```

**Check the key type.** Look at the prefix of the value sent in `x-api-key`. A prefix of `sk-ant-admin01-...` marks an Admin API key, which the directory and effective-settings endpoints reject with 403. They accept only Compliance Access Keys (`sk-ant-api01-...`) made in claude.ai or, for a parent organization enrolled in Centralized Management, at admin.claude.com.

**Check the scopes.** If listing organizations succeeds and listing users fails, suspect a missing scope. `read:compliance_org_data` covers most directory calls and effective settings, but it does not cover users. The user endpoint, the group-member endpoint, and the user-preference endpoint (in beta, for Claude Enterprise organizations only) need `read:compliance_user_data`. Create the key with both scopes when it will be used to enumerate the directory.

**Separate keys per organization are unnecessary.** A Compliance Access Key that covers the parent organization reaches all linked organizations under it, so the same key can list users in each of them.

**Confirm the fix.** A successful call returns one page of that organization's users, ordered by the date they joined the organization, earliest first. Every record carries `id`, `full_name`, `email`, `organization_role`, and `created_at`. The `limit` and `page` query parameters control paging.